**Q: What's the one-liner to get Claude Code onto Ubuntu? And is it the same for my Mac?**

It is the same command. The native installer for Claude Code on macOS, Linux, and WSL is:

```bash
curl -fsSL https://claude.ai/install.sh | bash
```

Open a terminal on either machine and run it. The download shows no progress, so give it time to finish. Afterward, open a new terminal window and run `claude --version`, which prints a version number on a working installation. This is the recommended install method, and it keeps Claude Code updated automatically in the background. Native Windows outside WSL uses different commands, one for PowerShell and one for CMD.